Searching the chat with Ctrl+F, or Cmd+F on macOS, became possible in the new look of the Claude Code extension for VS Code in version 2.1.339. That look also gained forms for replying to MCP servers that request input, follow-up tasks that Claude suggests and a single click launches in a new session, and session renaming by Claude when asked or when the topic has clearly changed. Fresh installs open in this look; to return to the previous one, switch off `claudeCode.newLook` in the settings.